**New on the security team here. How does investigating a flagged agent message differ from a normal flagged message?**

If the message came from Claude Managed Agents, its Transcript in Enterprise Frontier Safeguards (beta) carries the session's ID where the prompt and response would be. You investigate the Safety Case through the session's events instead:

1. Find the session ID in the Transcript file, or read the message through the Safety Cases API (beta, select platforms).
2. List the session's events, using a Developer API key that can view sessions in the Safety Case's workspace.
3. For a session with threads, list each thread's events as well.

Go through the entire session. Its events aren't a complete record of Claude's input and output, so the flagged content might not appear.